Priya's team reaches Claude through Amazon Bedrock. Her platform group handed her an inference profile ARN, the identifier Bedrock uses for an inference profile, and asked that her Claude Code sessions use it. She would rather keep choosing models from the `/model` picker as usual.

Claude Code's `modelOverrides` setting fits. It is an object whose keys are Anthropic model IDs and whose values are provider-specific model IDs, such as Bedrock inference profile ARNs. Each model picker entry then uses its mapped value when Claude Code calls the provider API.

```json
{
  "modelOverrides": {
    "claude-opus-4-6": "arn:aws:bedrock:us-east-1:123456789012:inference-profile/example"
  }
}
```

The key is unset by default. It can go in any settings file: user (`~/.claude/settings.json`), project (`.claude/settings.json`), local (`.claude/settings.local.json`), or the managed settings an organization deploys.